December 16, 2026 was the cutoff for most existing users, while those on Enterprise plans had until January 8, 2027. These dates, published in Anthropic's Claude changelog on December 2, 2026, marked how long people could continue with the standalone Claude Science app where it was already installed. Past the cutoff, Claude Science is used in Claude, once it becomes available to the person there.